**Four mistaken assumptions about local sessions in the Compliance API**

The local session endpoints under `/v1/compliance/apps/sessions/local` return conversations that Claude Enterprise users run on their own machines. They need the `read:compliance_user_data` scope, and coverage of some products is in beta.

**"A user deleted the chat in Excel, so the API will show it as deleted."**
It will not. In Claude for Microsoft 365 and in the Claude add-ins for Google Docs, Google Sheets, and Google Slides, deletion happens on the client alone. A local session object has no `deleted_at` field, and the session remains in the list until retention removes it.

**"One open window equals one session, and the ID can be parsed."**
A session record maps to one client session ID. Clearing the context or opening a new conversation begins another record. The `id` is an opaque string whose format might change without notice, so code should store and compare it without validating its structure.

**"`office_agents` means Microsoft 365."**
The `product_surface` field names the product behind a session. When it holds `office_agents` with no suffix, the app was not recorded. The session came from either Claude for Microsoft 365 or a Google add-in, and no other part of the response settles which.

**"Raising the retention period brings old transcripts back."**
Changing the organization's custom conversation retention period has two effects. The endpoints immediately stop returning activity older than the current period. Separately, every captured message is stored for whatever period applied at its capture. Content that has already expired therefore stays gone when the period is lengthened afterward.